**Which TRES Finance export has a Commit Time column?**

A TRES Finance workbook whose 36-column raw_data tab carries Commit Time, Balance State, Unit Price, and both Historical Balance and Running Balance in token (T) and fiat ($) form comes from one particular balance export. Three summary tabs sit beside that raw data: Fiat Value Summary, Amount Summary By Application and Amount Summary. In the catalog kept by the tres-report-advisor skill of the TRES Finance plugin for Claude Code, this layout belongs to Asset Balances - Archives, a member of the Balance Reports category identified by the API type `ARCHIVED_BALANCES`.